CoCounsel, the Thomson Reuters assistant for legal work, was showcased rebuilt on the Claude Agent SDK at Anthropic's Briefing: Enterprise Agents event in February. Anthropic's later legal industry release added an MCP connector linking Claude to CoCounsel Legal, and Anthropic said that with the release the integration ran both ways. It added that Harvey, Solve Intelligence, and others were doing the same.